A bare "exit code 1" error was once what the Claude Agent SDK for Python raised when the CLI exited after a terminal error result. Since SDK release 0.2.140, callers have received a structured payload in that case, and they can pick a response to the failure without matching strings. The payload includes `terminal_reason`, `api_error_status`, `subtype`, `errors`, `result`, `session_id` and the raw `data` dict. It arrives on `ResultError`, an exported subclass of `ProcessError`.

```python
try:
    ...  # run the agent
except ResultError as e:
    print(e.session_id, e.errors)
```